Samuel, a privacy counsel, has read one clause of a new AI law several times and can defend two different readings. He worries that an assistant will pick one and present it as settled, leaving him to advise the business with false confidence.

The reg-gap-analysis skill addresses this worry in its instructions. The skill belongs to the ai-governance-legal plugin in Anthropic's claude-for-legal repository, and it compares new AI regulation with a team's governance posture. It tells Claude that when a regulation is genuinely ambiguous, it should say so and not paper over the uncertainty.

The reason given is that "legal teams need to know when they're on solid ground versus when they're making a judgment call." For Samuel, the unclear clause should arrive marked as unclear. The decision stays with him, since the plugin's outputs are drafts for attorney review.